**Q: One of our users has a `restriction` on their Claude API user profile. Are they cut off completely, and does it ever end?**

Not necessarily cut off. An entry of type `restriction` in the profile's `enforcement_actions` array means Anthropic has limited how it serves that end user until the action is resolved, and the user may still be served in part. The entry's `id` (`enac_...`) stays stable while the action is open. `expires_at` gives the RFC 3339 time when the action ends on its own, after which it stops showing. It is `null` when there is no end date, and always `null` when `reason` is `account_compromise`. The array is absent under `user-profiles-2026-09-04` and earlier beta headers.